# Help desk questions about Claude Desktop SSH remote session errors

**What should a user send when an SSH remote session fails?**
Ask for the title of the error card and the text under **View details** on that card, since either can be looked up to find the cause. Earlier versions of Claude Desktop can word a message differently.

**The details contain two host names. Which one is blocked?**
Take this message:

```text
SSH host "bastion.corp.example.com" is not allowed by your organization's managed settings. It is a jump host on the way to "build01".
```

The first name is the blocked one. It is a jump host, an intermediate host on the route to `build01`. An administrator reads Anthropic's warning about jump hosts and the allowlist, then adds that first name to `sshHostAllowlist`, the list of permitted SSH hosts.

**A Windows user's connection test says "Host key can't be checked". What does that point to?**
A missing `ssh-keygen.exe` can cause it. The user may see it as a "Host needs the OpenSSH client" card rather than as a host key error.

**How is the missing program confirmed and fixed?**
If the `sshClientPath` setting names an SSH program, look for `ssh-keygen.exe` beside it. Then run `where.exe ssh-keygen` in a new Command Prompt or PowerShell window, as the user who runs Claude Desktop. When both checks come up empty, install Win32-OpenSSH 9.4 or later and run the command again to confirm that the program is on the user's `PATH`. The user then quits and reopens Claude Desktop.